Fixing `` `tool_result` blocks must come before other content ``, a 400 error that the Claude Messages API returns for requests with async tools, turns on one question: where is the content that precedes the late result? A late result is a `tool_result` block that follows a call's earlier running result. Two positions are possible. If the content shares the late result's `user` message, the `tool_result` blocks move ahead of it. If it has a `user` message of its own right before the late result, it moves after the results or is dropped.